End-to-end (E2E) tests for Canopy, the JIRA-like app specified for Anthropic's AWS re:Invent 2025 coding agent demo, run against the live frontend and API near the very end, just ahead of final testing and bug fixes. Six finishing tasks precede them: preferences with theme switching, data export and import, app-wide keyboard shortcuts, animations, completing the dark theme, and optimizing performance. These eight steps, numbered 42 to 49, make up Phase 4 (Integration + Polish) of the Canopy build plan, kept in a GitHub repository that is now archived.